After a product launch, the temporary team that built it is disbanding. Aisha, the engineering operations lead, wants to clear out that team's special Claude Code configuration, and she asks whether she must also take the team out of the group ordering by hand.

A single call does both jobs. The beta Claude API's Delete RBAC Group Claude Code Managed Settings endpoint is:

```
DELETE /v1/organizations/claude_code/managed_settings/rbac_groups/{rbac_group_id}
```

Aisha puts the ID of the team's RBAC Group (role-based access control group) in place of `{rbac_group_id}`. The request has two effects. It deletes that group's Claude Code managed settings, and it removes the group from `rbac_group_order`. Because the second effect is part of the delete operation, she does not need a follow-up step to take the group out of `rbac_group_order`.